**Expanding a Bedrock platform into another Region**

*We're adding a second AWS Region next sprint. `put-account-data-retention` was run when we launched in `us-east-1`. Done already, right?*

Only for `us-east-1`. The command `aws bedrock put-account-data-retention` sets the retention mode of your platform's AWS account in the one Region named by `--region`. Your launch call presumably looked like this:

```bash
aws bedrock put-account-data-retention --mode aws_review --region us-east-1
```

If you'll serve Claude Fable models or Claude Opus 5.6 from the new Region to end customers who don't use Enterprise Frontier Safeguards (EFS), repeat the call there, keeping `--mode aws_review` and changing the `--region` value. A platform on Amazon Bedrock that operates in several Regions runs it once in each of them.